Sam paused his Claude subscription for a two-month break from freelancing. After he returns and his subscription is active again, Monday passes without the weekly repository cleanup that used to run by itself.

The cleanup is a Claude Code cloud scheduled task, formerly called a routine. It is a saved prompt with repositories and connectors that runs automatically in the cloud, and the feature is in research preview on Pro, Max, Ultra, Team, and Enterprise plans. While a subscription is paused, its scheduled tasks are put on hold and don't run, so nothing ran during Sam's break.

An active subscription isn't enough to restart them. Once the subscription is active again, Sam has to turn his scheduled tasks back on. He manages them at claude.ai/code/routines, and `/schedule list` in the CLI shows which tasks he has.